Ken supports a small architecture practice. He has just run a permissions check for Claude's Microsoft 365 access, followed the link to approve a missing calendar permission, and now expects to start the whole check over.

He doesn't have to. The check is **Test permissions** for the local Microsoft 365 connector in Claude Desktop on 3P, available in the in-app configuration window of Claude Desktop 20.3155.0 or later. It asks for a Microsoft sign-in and lists every permission not yet approved, with the tools that depend on it.

When Ken opens Microsoft's approval page from the link in the test's result and then returns to the configuration window, the window checks the permissions again by itself. The automatic recheck is tied to using that link and coming back to the window.